Kwame maintains a property-listings MCP server that estate agents use as a Claude connector. Its sign-in runs on Microsoft Entra ID, where his team keeps two app registrations: one for the OAuth client that requests tokens and one for the API that receives them. After seeing `AADSTS9010010`, he isn't sure which of the two needs editing.

It is the API registration. The error means that the `resource` value Claude sends, the MCP server URL with its path, isn't a registered Application ID URI. Kwame opens the Microsoft Entra admin center at `https://entra.microsoft.com`, selects the app registration that represents the protected API rather than the client one, and registers the MCP server URL there under **Expose an API**. With separate registrations, he also confirms that the client has an admin-consented API permission for the scope that the API exposes.